**If I hand an analyst view-only rights on Claude Platform on AWS, do they see names and metadata, or can they fetch the actual bytes of files and skills?**

They can fetch the bytes. The IAM action `GetFile` authorizes both `GET /v1/files/{id}` for metadata and `GET /v1/files/{id}/content` for the download. `GetSkill` works the same way: besides `GET /v1/skills/{id}`, `GET /v1/skills/{id}/versions` and `GET /v1/skills/{id}/versions/{version}`, it authorizes `GET /v1/skills/{id}/versions/{version}/content`.

"Read-only" here means the principal can't write, and it does include downloading. The list routes sit under separate actions, `ListFiles` and `ListSkills`, which authorize only `GET /v1/files` and `GET /v1/skills`.